**The `transaction-response` Bundle**

`transaction-response` is the Bundle type returned with HTTP 200 OK when a FHIR transaction succeeds, as shown in the bundle reference of the `fhir-developer` skill in Anthropic's Claude for Healthcare plugin. For each created resource, the entry gives the server `fullUrl` and a `response` object. That object contains the status `201 Created`, a versioned `location` following the pattern ResourceType/id/_history/1, and the weak `etag` W/"1".

```json
{
  "fullUrl": "https://fhir.example.org/Patient/123",
  "response": {
    "status": "201 Created",
    "location": "Patient/123/_history/1",
    "etag": "W/\"1\""
  }
}
```